`disableWorkflows` is the Claude Code setting that turns off dynamic workflows, the scripts that orchestrate many subagents. For your own use, add it to `~/.claude/settings.json`:

```json
{
  "disableWorkflows": true
}
```

It persists across sessions, as does switching the Dynamic workflows toggle off in `/config`. A third route is the environment variable `CLAUDE_CODE_DISABLE_WORKFLOWS=1`, which Claude Code reads at startup and so applies wherever you set it.